**Troubleshooting: my MCP App appears as an opaque box in Claude**

*Symptom:* An MCP App shows a solid rectangle, a brief flash of white or near-black, or a bordered card instead of blending into the chat.

Claude's own frames are not the cause. Claude runs MCP Apps in a sandboxed iframe, and all the frames between your widget and the conversation are transparent to begin with. Check these causes in your own app.

**A painted page background.** An opaque background on either `<html>` or `<body>` covers the chat surface. Set both explicitly:

```css
html,
body {
  margin: 0;
  background: transparent;
}
```

**A mismatched `color-scheme`.** When an iframe's `color-scheme` differs from that of the embedding page, the browser supplies an opaque canvas backdrop, white in light mode and near-black in dark mode. Declare both schemes in the document head so that your document adopts whichever mode the host uses:

```html
<meta name="color-scheme" content="light dark" />
```

The browser then drops the backdrop, and the CSS `light-dark()` values in Claude's tokens resolve correctly.

**A flash on load.** The SDK helper `applyDocumentTheme`, from `@modelcontextprotocol/ext-apps`, sets `color-scheme` too, but only once your script runs. If you removed the meta tag as redundant, restore it: it covers the first paint and prevents the opaque-backdrop flash.

**A border you didn't draw.** A host can wrap the widget in its own bordered card. Set `prefersBorder: false` in the UI resource's `_meta.ui` object to prevent that. Claude web is borderless by default, but other hosts differ, so the explicit setting keeps the app portable.